With the breached link already shut down, a cinema chain's engineer sees little point in hunting for old keys and their backups. The security team, meanwhile, has asked for something to examine.

Deleting the stored credentials of a compromised MCP tunnel in Claude Enterprise keeps a new install from using the old certificate authority (CA) again. The deletion includes your own CA, if you deployed one, and the engineer works with the install's own cluster context, name and directory.

The security team's request is handled first: one copy goes into encrypted offline storage, and that evidence copy is kept throughout. Every other backup belongs on the deletion list. Backups of the credentials are deleted when no install uses the CA.